**I've written a Python MCP server by following Anthropic's mcp-builder skill. Is there some final review I'm supposed to do before I call it finished?**

There is. The Python MCP Server Implementation Guide, a reference file in the mcp-builder skill of the anthropics/skills GitHub repository, closes with a Quality Checklist meant to be run before you finalize the server. It has six groups. Strategic Design comes first, followed by Implementation Quality, Tool Configuration, Advanced Features (where applicable), Code Quality and Testing. Each group is a list of checkbox items. Tool Configuration, for instance, looks at decorators, Pydantic input models and docstrings, while Testing confirms that the server actually runs. Advanced Features is the one group whose heading marks it as conditional.